**`rate_limit_error` and `overloaded_error` compared**

`rate_limit_error` (429) and `overloaded_error` (529) are separate Claude API errors with separate causes. The 429 is about your own organization's usage, for example hitting a rate limit or reaching a spend cap such as the usage tier's monthly one. The 529 is about the API itself, which is temporarily overloaded. That can occur when traffic is high across all users, not just yours.